Suppose a user on a paid Claude plan with code execution enabled opens a chat with a very large first message. Claude's automatic summarization of earlier messages usually keeps long conversations going, but this is one of the rare situations where the input can still be too long. The user can split the material into smaller pieces handled one at a time, send a summary or only the key sections, have Claude pick out the most relevant portions first, or begin a new conversation. These are the remedies for a length limit error.